Say your Claude Enterprise MCP tunnel has three installs of the tunnel stack: two Helm installs in one cluster and a stopped Docker Compose install. Before removing any of them, you check all three. Each Helm install is addressed by its own name and cluster context, and the Docker Compose one through its own deployment directory. What you print and record for each is its certificate authority (CA) fingerprint, which reveals the installs sharing a CA.